**Q: Mobile dev, Apple platforms only. Can the app on the device call Claude directly, and which APIs would it be able to use?**

It can, through App Attest, the Claude API authentication method for iOS and macOS apps. App Attest lets the app call Claude straight from the device, and you register your app in order to use it.

The scope is specific: App Attest reaches Messages and token counting, within one workspace. Like CLI sign-in and Workload Identity Federation, it supplies a short-lived access token, so you have no key to create, copy, or rotate. It applies to organizations in the Claude Console at `platform.claude.com`.